# Questionnaire for a hosted login vendor before adding Claude sign-up to a connector

A team whose login system runs at a vendor can still let people sign up with Claude from a connector. The feature is in beta. These questions show whether the setup meets the prerequisites.

**1. Do we control the authorization endpoint and the login page?**
Control of both is required, even though the vendor hosts them.

**2. Can the endpoint react to a query parameter?**
A person who chooses **Continue with Claude** in Claude's dialog box arrives with `idp_hint=claude`, which asks us to skip the login form and sign them in with Claude:

```text
https://auth.example.com/authorize?response_type=code&client_id=CLAUDE_CLIENT_ID&...&idp_hint=claude
```

`CLAUDE_CLIENT_ID` is the client ID that our server uses for Claude. After **Use a different login**, the request carries no such parameter.

**3. How will the authorization server prove that it is our app?**
When the OAuth app is a confidential client, the server needs a means of authenticating as it, such as a client secret or client assertions from AWS, Google Cloud, or Kubernetes. We then configure the app's client authentication to accept that server too.

**4. Does the setup depend on input collected in Claude first?**
Claude can't show a form before the connector connects. A region picker or a server URL field rules the connector out. It must also be a remote connector, listed with **Authentication requirement** set to **Always required**.

**Items that stay with us.** We supply the Admin role in a Claude Console organization and a homepage on a domain that we can prove we control.